**The Unverified mark on an interactive connector**

**Unverified** is a mark that Claude can put on a connector while the connector's interactive app is open in a conversation. It goes with the Custom label, one of the connector verification labels alongside Verified and Community. Custom means two things: the connector was added by its address instead of from the Connectors directory, and Anthropic hasn't reviewed it. The app comes from the connector's developer, so trust it only as far as you trust that developer.